**One day of skill usage from the Claude API**

To pull skill usage for one particular day rather than a span of days, a Claude Enterprise organization names that day in UTC, written as YYYY-MM-DD, with 2026-01-01 as the earliest allowed value. On `GET /v1/organizations/analytics/skills`, which requires the `read:analytics` scope, the parameter for this is `date`. Ranges are requested with `starting_date` instead, and the two parameters must not appear in the same request.

```http
GET /v1/organizations/analytics/skills?date=2026-01-15
```